Structured validation, WebSocket connections and a CSV batch upload endpoint each account for one benefit of replacing FTP-based partner integration with a REST API. Validation reduces integration errors, WebSockets give real-time tracking where FTP imposed delays, and the batch endpoint keeps the new platform backward compatible. These three results are credited to a logistics company's migration with Claude Code in a sample scenario from Anthropic's Code Modernization Playbook, which also says the company cut integration errors by 90%.